**Seeing a tool call on both sides of its execution**

Tracking a tool call's parameters and its results involves intercepting it twice: once ahead of execution and once afterwards. The Claude Agent SDK's Python research demo covers both moments for all tool calls, with `tracker.pre_tool_use_hook` for the first and `tracker.post_tool_use_hook` for the second.

```python
hooks = Hooks(pre_tool_use=[tracker.pre_tool_use_hook], post_tool_use=[tracker.post_tool_use_hook])
```

This `Hooks(...)` pattern is the one shown for the Multi-Agent Research System, the `research-agent` demo in the `anthropics/claude-agent-sdk-demos` repository.